**Two kinds of data, two outcomes, once the IAM roles are gone**

Some files keep disappearing on schedule and others sit until you act. That is the state of a customer-owned Amazon S3 bucket after an organization ends Anthropic's access to it under Enterprise Frontier Safeguards (EFS, in beta). The files that keep expiring are Transcripts and Safety Cases, in a bucket that holds them, because the lifecycle rules stay in force until you edit them. The content that waits for your own delete is Sealed Safety Data.